`claude_insights_report_feedback_submitted` is the Compliance API activity recorded when feedback is submitted on a Smart Report. The feedback can come from an organization admin, from the delegate who ran the report (a member allowed to run reports on a limited scope), or from a member it was shared with. The event identifies the rated report in `report_id` and leaves out both the ratings and the member's written comment.

```json
{
  "type": "claude_insights_report_feedback_submitted",
  "report_id": "insr_01HX..."
}
```